**Q: Why put performance management in an AI tool at all? Isn't there dedicated software for that?**

Lattice answers this in its plugin listing on the Claude marketplace. The listing opens with the argument that "Performance management doesn't happen just in performance management software." In Lattice's view it also takes place in meetings, feedback, goals and updates, and "increasingly in the AI tool you open before your email." That reasoning is the stated basis for Lattice MCP, which connects this context into Claude. The word "just" matters here: Lattice is saying that dedicated software is one of several places where performance management happens, and that an AI tool is a growing one among them.